**Reading the full text of a past memory snapshot**

Suppose a developer has located an interesting entry in the version list of a Claude Managed Agents (beta) memory store and now wants the complete text captured in that snapshot. Requesting the version by its own ID gives back everything shown in the list together with the whole `content`.

```
GET /v1/memory_stores/{memory_store_id}/memory_versions/{version_id}
```

Here `version_id` is the snapshot's `memver_...` identifier, and the operation is called GetMemoryVersion.